**Personal Access and Usage Attribution (Cyber Verification Program)**

Personal Access is the All Access Levels rule in Anthropic's Cyber Verification Program (CVP) that each Approved User, a person approved to use the access, signs in as themselves. It prohibits shared sign-ins, seats, sessions, and workload identities. Browser extensions or proxy tools that expose a session to people who are not explicitly Approved Users meeting all the requirements are also barred. Usage Attribution adds that user profiles must remain enabled on the Granted Workspace, the workspace with the grant, so requests can be attributed to a named user or workload identity.